# Worked example: a single-cell project with Claude for Life Sciences

A biologist has her own single-cell RNA-seq data and wants to move from sequencing results to a figure. Single-cell data processing with automated cell population identification is a common use of Claude for Life Sciences, and so are figure creation and interpretation. Four of its tools fit her project.

**Analysis.** She works in the Claude Desktop App, because the 10x Genomics integration is available as a Desktop Extension for that app. The integration makes single cell and spatial analysis a conversational workflow, so a biologist can analyze her own sequencing data by talking with Claude. A core lab can use the same integration for batch processing.

**Quality control.** For this step she uses the `single-cell-rna-qc` skill, which enables Claude to perform quality control on single-cell RNA-seq data according to scverse best practices.

**Related data.** She next wants to know what other biomedical data exists on her topic. The Synapse.org connector lets her discover data across all of Synapse and see how projects are structured. Retrieving information on data assets is a function for authorized users.

**Figure.** To present the result, she asks Claude to search BioRender for relevant content. The BioRender connector looks through that service's collection of scientific figure templates and icons, which helps her create the figure faster.

Her follow-up work matches other common uses of Claude for Life Sciences: generating hypotheses from multi-source data, synthesizing literature with citations, optimizing a protocol, and producing an experimental design informed by the literature.